The user profile ID of an end customer travels in the request body on Amazon Bedrock. When a company offers zero data retention (ZDR) there, it moves eligible end customers' traffic to the AWS account that has ZDR, and the requests for each of those customers include that customer's own ID. The move happens after the Anthropic account team confirms that ZDR is on.